**Feasibility review: four requests for an internal plugin admin tool**

An IT team asked which of its wishes could be built on the Plugins API, which manages plugins for Claude Enterprise organizations with an Enterprise Admin API key. Claude Console organizations and organizations with HIPAA readiness enabled cannot use it.

**Request 1: a button that revokes a member's share.** Not feasible. A share is access that the owner of a member-owned plugin has given to others, and the API exposes shares for reading only: no call adds, changes or withdraws one. The tool can display shares, with a caption saying that a share works only while the organization has that kind of sharing switched on in claude.ai.

**Request 2: a wizard that sets up a GitLab marketplace.** Not feasible. Marketplaces are created, linked to a repository and deleted in claude.ai. Through the API the tool can read them and set an organization marketplace's default installation setting.

**Request 3: renaming a marketplace.** Not feasible, because `name` stays the same for as long as the marketplace exists. A read-only card can show `name`, `source` (one of `manual`, `github`, `gitlab`, `public_git`) and `owner`, which is shaped like a plugin's owner, for example `{"type": "organization"}`.

**Request 4: a "clear override" action.** Feasible for organization-owned plugins. An installation setting controls who can use such a plugin, and `DELETE /v1/organizations/plugins/{plugin_id}/installation_settings/{target}` removes one under the `write:plugins` scope. The interface has to make the target explicit. Passing `organization` drops the plugin's own organization-wide setting. Passing a group's `rbac_group_` ID drops that group's setting, after which its members get the organization-wide value or the setting of another group they belong to.